The `dpa-review` skill in Anthropic's claude-for-legal repository ends each Data Processing Agreement review with a next-steps decision tree, following `## Outputs` in the plugin's CLAUDE.md configuration. Claude customizes the options to what the review just produced. There are five default branches: draft the X, escalate, get more facts, watch and wait, and something else. The skill calls them "a starting point, not a lock-in." The choice among the options belongs to the lawyer.